Valence, which works with large employers through its AI coach Nadia, was setting Claude up to brief its team before every quarterly business review as of Anthropic's November 2026 Claude Tag guide for startups. The brief covers customer health, open deals, blockers and next steps. Valence was also working to smooth the handoff from sales to customer success. Principal AI engineer Sameer Bansal said: "When a deal closes, Tag builds the handoff from the deal history, calls and contract: who's who, what was promised, what's customized, and what's still open. Customer success then reviews it before their kickoff."